A factory's maintenance-manual assistant is moving to Enterprise Frontier Safeguards (EFS, in beta), and the engineering manager's staffing sheet has no row for looking at flagged usage. He assumes that people at Anthropic will sort through whatever gets flagged and call if something matters.

That row needs names from his own team. With EFS, Anthropic Human Review, in which a small, specialized Anthropic team can review monitoring findings, is always off. The customer's team reviews any findings.

The detection step is still Anthropic's. Automated safety monitoring is a set of automated systems that look for patterns of misuse across many requests, and under EFS those systems analyze data stored in the customer's cloud account. No person sees the content at that step, and the factory can't add classifiers of its own. The manager assigns two engineers to review what the monitoring finds.